# Timeline: the first minutes of a privacy-legal setup

The privacy-legal plugin in Anthropic's GitHub repository anthropics/claude-for-legal is configured through its cold-start-interview skill, which prescribes a fixed opening order for Claude.

**1. The fork-first preamble.** Before any question, Claude is told to show 3-4 short lines and no more. They say that privacy-legal is for people who run the privacy program: privacy impact assessments (PIAs), data processing agreement (DPA) reviews, data subject access request (DSAR) responses and regulatory gap analysis. Anyone working in another area is pointed to `/legal-builder-hub:related-skills-surfacer`.

**2. The choice.** The preamble offers a 2-minute setup that records the user's role, DPA side (processor, controller or both) and primary jurisdictions, with sensible defaults elsewhere. The 15-minute setup adds DPA playbook positions for the processor and controller sides, PIA template structure drawn from a reference PIA, the full regulatory footprint and processing-activity seeds. A quick setup can be upgraded at any time with `/cold-start-interview --full`. Claude is to show nothing further until the user picks.

**3. The orientation.** After the pick, Claude is to explain what the plugin maintains: a practice profile (DPA playbook, PIA house style, regulatory footprint), a processing-activity register, and per-activity PIAs and DPA reviews. The interview writes the user's way of working into a plain-text file that the plugin reads every time, and every answer can be changed later.

**4. The statement on inputs.** The orientation goes on to say that setup does not read personal Claude history, other conversations or the home-directory CLAUDE.md. If something relevant is already visible in the conversation, Claude is to ask before using it, so nothing personal enters the configuration unless the user types or approves it.

**5. The handoff.** The orientation ends with: "Ready? A few quick questions first, then we'll go deeper."